An office administrator sets up an agent to draft emails and notices that it can also open the finance team's shared folders. Anthropic's guide "Zero Trust for AI agents" uses this very case: an email-drafting agent needs email permissions, not access to the finance department file share. The fix at Foundation, the guide's minimum tier, is role-based access control (RBAC) with deny-by-default. The administrator defines roles that match agent functions, assigns each role the minimum permissions it requires, and blocks all access that has not been explicitly granted. Under that setup the finance share stays closed because nobody granted it to the email role. The guide holds that, at a minimum, agents should have only permissions related to their role, and it cautions that RBAC is "a starting posture, not a destination."